**Q: How does Claude Code rank permission modes by permissiveness? Is auto looser than acceptEdits?**

From least to most permissive, the order is:

1. plan
2. Manual and `dontAsk`
3. `acceptEdits` and auto
4. `bypassPermissions`

Neither `acceptEdits` nor auto sits below the other: each counts as more permissive than the other.

The ranking matters in agent view (`claude agents`, a research preview) when you open it with `←` and dispatch a background session. Claude Code refuses a `defaultMode` from the project's `.claude/settings.json` or `.claude/settings.local.json` that is more permissive than the mode of the session you came from. Coming from an auto-mode session, a project `defaultMode` of `acceptEdits` counts as more permissive and is refused.